**Was the top chat agent setting in the latency cookbook a clear winner, or were others basically as fast?**

Two others were statistically tied with it. In the Claude latency optimization cookbook (November 2, 2026), the fastest chat agent setting by median (p50) task time was Opus 5.5 at low effort with fast mode, prefetch and bigger pages, at 2.3s and 96.9% correct. Prefetch and bigger pages are the two agent loop changes that were tested.

The ties were Opus 5.5 at low effort with fast mode plus prefetch (97.7%, p50 2.4s) and Opus 5.5 at medium effort with fast mode plus prefetch and bigger pages (97.9%, p50 2.4s). "Tied" means the difference from the fastest was not significant. All eight of the fastest settings that met the 95% accuracy bar were Opus 5.5 with fast mode.